Self-hosted Claude Managed Agents on Kubernetes relies on a sandboxed runtime to put a boundary between the commands that agents run and the kernel of the node. Two such runtimes are available for this role: gVisor and Kata. Anthropic's recommendation is to use one of the two. The standard container runtime, `runc`, is the fallback for nodes that support neither, and under it agents' commands share the node's kernel.